**Q: Claude Office add-in, Outlook, our own Entra app. What Graph permissions?**

A: Five are needed, all of the Delegated type. For the Outlook (Graph) use case, where the manifest's `graph_client_id` key is set and Graph permissions are consented against your app, the claude-for-msft-365-install plugin says to open *API permissions*, choose *Microsoft Graph*, select Delegated, and add these:

```
Mail.ReadWrite
Calendars.Read
People.Read
User.Read
offline_access
```

Then click **Grant admin consent** for your tenant on the same *API permissions* page. Without that step, every user sees a consent prompt, or is blocked if user consent is disabled.